**Q: It makes me nervous that the model picks its own actions. With the Claude Agent SDK, who actually has the final say on whether something runs?**

You do. Claude determines which tools to call based on the task, but the developer controls whether those calls are allowed to execute.

The overall level of human oversight comes from the permission mode, set with `permission_mode` in Python or `permissionMode` in TypeScript. The mode doesn't act alone. The SDK evaluates the active mode together with your allow rules (`allowed_tools` / `allowedTools`, which auto-approve tools) and deny rules (`disallowed_tools` / `disallowedTools`, which block them), and it does so in a fixed order. As one example, `"default"` mode sends calls that need approval and aren't covered by allow rules to your `canUseTool` callback.